Working alone on a virtual classroom, Rafael looks up a method in the documentation for Zoom's Unreal package and finds himself sent to a description written for Windows. He wants to know whether he can rely on that description, now and after his next upgrade.

According to the Unreal Meeting SDK versioning reference in the partner-built Zoom plugin for Claude, this is how the wrapper docs are arranged. The wrapper is the Unreal package for the Zoom Meeting SDK, and for unchanged methods its docs refer to the base behavior of the Windows SDK. The reference lists this among its contradiction and drift notes and says to "verify assumptions per wrapper release."

Rafael can read the Windows SDK description as the documented base behavior, then confirm that the method acts that way in the wrapper release he uses. When he moves to another wrapper release, he repeats the check.